# Briefing for the network team: what Anthropic must be able to reach

Workload Identity Federation lets our workloads obtain short-lived Claude API tokens by presenting a JWT from our identity provider (IdP). Anthropic verifies each signature against the IdP's public key set, the JWKS. The endpoints that it contacts depend on the `jwks.type` registered for the issuer.

**`discovery` involves two fetches.** Anthropic requests `/.well-known/openid-configuration` beneath `issuer_url`, or beneath `discovery_base` if that optional field is set because the discovery URL differs. It then follows the document's `jwks_uri` to get the keys. The discovery document has to be a standard OIDC one on the public internet. Most managed providers (EKS, GKE, Cloud Run, GitHub Actions, Entra ID) support this default mode. To test it, fetch the document over public HTTPS on port 443 and confirm that `jwks_uri` resolves.

**`explicit_url` involves one fetch.**

```json
{ "type": "explicit_url", "url": "https://..." }
```

Only `url` is contacted. Anthropic never connects to `issuer_url`, which serves purely as a string to compare with the JWT's `iss` claim. If our discovery document is internal-only or absent but the JWKS is publicly reachable, this mode fits. The test is to fetch the JWKS URL directly.

**`inline` involves none.** The keys are supplied in the issuer configuration, and `issuer_url` is again used only for the `iss` comparison. With no endpoint to probe, the equivalent check is whether the signing key has rotated since the keys were registered.

**Certificates.** An issuer that serves TLS from a private CA can be registered with the optional `ca_cert_pem` string, which both fetching modes, `discovery` and `explicit_url`, accept.

When debugging a failed exchange by hand, these reachability tests come last, after the JWT's claims have been compared with the issuer and the rule.